One question from a dispatcher, such as "Which vans can cover tomorrow's routes?", makes a fleet-scheduling assistant call Claude four or five times before an answer appears. The developer wants one token allowance for the whole answer and assumes each API call would start with a fresh one.

A task budget behaves the way the developer hopes. It covers an agentic turn, meaning everything Claude does in response to one user message that carries no tool results. That turn can span several requests: the first carries the dispatcher's question, and later ones resend the history with a tool result appended. All of them draw down the same budget.

To use it with a supported model such as `claude-opus-5-6`, add `task_budget` with `type` set to `"tokens"` and a `total` to `output_config`, and send the beta header `task-budgets-2026-03-13`. The budget is advisory, whereas `max_tokens` caps each individual request.